# Briefing: Reviewing Client Code for Memory Stores

This briefing is for engineers who review code that calls the memory store endpoints in the Claude API beta reference. A memory store is the top-level resource, and every path discussed here starts with `/anthropic/v1/memory_stores`.

**The collection.** At `/anthropic/v1/memory_stores`, with no identifier, POST is Create a Memory Store and GET is List Memory Stores.

**One store.** Three methods share `/anthropic/v1/memory_stores/{memory_store_id}`. GET retrieves the store, POST updates it, and DELETE deletes it. A reviewer should confirm that update calls use POST and include the identifier, since a POST without the identifier goes to the creation endpoint.

**Archiving.** Archive a Memory Store has its own endpoint, `POST /anthropic/v1/memory_stores/{memory_store_id}/archive`. It is a different operation from `DELETE /anthropic/v1/memory_stores/{memory_store_id}`, so code meant to archive a store should not send the DELETE request. The `/archive` suffix also matters within POST calls, because dropping it leaves the path that updates the store.

**Memories.** These are nested under their store. Create a Memory is `POST /anthropic/v1/memory_stores/{memory_store_id}/memories`, and List Memories is a GET request to the identical path.

**Redaction.** The redact operation targets a memory version and needs two identifiers, one for the store and one for the version:

```
POST /anthropic/v1/memory_stores/{memory_store_id}/memory_versions/{memory_version_id}/redact
```

Its name in the reference is Redact a Memory Version. The path runs through `memory_versions`, not `memories`, and contains no `{memory_id}`.